Contextual help in Grafana is available wherever a user happens to be working, because it comes from a sidebar built directly into the interface. Behind the sidebar, Claude's capabilities are joined with best practices specific to Grafana and with an understanding of observability workflows. Grafana Labs, the company that makes the visualization tool, calls this sidebar Grafana Assistant.